**I'm new to BigID and keep getting lost in who has permission to what. Does the BigID plugin for Claude have something that draws those connections?**

The skill for that is `bigid-access-graph`, one of six skills in the BigID plugin on the Claude marketplace. It builds an interactive access graph that shows the relationships between four kinds of things: users, groups, permissions and data resources. The graph is built from BigID Access Intelligence data, which BigID's skill description abbreviates as ACI.